Claude Code searches the folders above the working directory for files such as `CLAUDE.md`, skills and `.mcp.json`, and those lookups can end up waiting on an automounter. The remedy on Claude Code v2.1.323 or later is to name the automount root folders to skip in the environment variable `CLAUDE_CODE_AUTOMOUNT_ROOTS`. Write every entry as an absolute path free of symlinks, using `;` between entries on Windows and `:` on Unix. A `settings.json` entry with one example path:

```json
{
  "env": {
    "CLAUDE_CODE_AUTOMOUNT_ROOTS": "/mnt/auto"
  }
}
```